Court dockets change while counsel is not looking, so Anthropic's `litigation-legal` plugin (claude-for-legal repository) pairs its interactive commands, run on invocation during work on a matter, with agents meant to run on a schedule. New filings in active-portfolio matters are pulled, candidate deadlines are computed, and both are cross-referenced against each matter's history and deliverables, weekly by default. The agent doing this is `docket-watcher`. Automatic scheduling itself is not shipped with the plugin, according to its README.